**Marking a server as `alwaysLoad` in a runner image**

Suppose you build an image for a Claude Code self-hosted runner and want sessions to wait at startup for an HTTP MCP server named `core`. That needs `"alwaysLoad":true` in the server's entry in `.claude.json`, and `claude mcp add` can't put it there because it lacks a flag for the key. Pass the key inside the server's JSON through `claude mcp add-json`:

```dockerfile
RUN claude mcp add-json core '{"type":"http","url":"https://mcp.example.com/mcp","alwaysLoad":true}' --scope user
```

Self-hosted environments run cloud sessions on your own infrastructure and are a public beta for Team and Enterprise plans.